**Parallel sessions on a Perforce game project**

Mireille builds gameplay systems in a studio whose code lives in Perforce. She wants two Claude Code sessions running side by side, each editing its own copy of the files, and so far she has been copying folders around by hand.

Claude Code's worktree isolation covers this need. A worktree is a separate working directory that keeps one session's file edits apart from another's. Claude Code creates worktrees with git by default, but for SVN, Perforce, Mercurial or any other version control system, two hooks supply custom logic. A `WorktreeCreate` hook holds the commands that build the isolated copy, and a `WorktreeRemove` hook cleans it up when the session ends.

Mireille adds both hooks to her `settings.json`, with Perforce commands in each. She then starts a session in each terminal, using different names:

```bash
claude --worktree feature-auth
```